**The `match` block of Anthropic's Okta rule example makes sense to me. What's everything else in there for?**

Here is the full federation rule for Claude API Workload Identity Federation, which exchanges Okta JWTs for short-lived Anthropic tokens:

```json
{
  "name": "okta-pipeline",
  "issuer_id": "fdis_...",
  "match": {
    "subject_prefix": "0oa1b2c3d4e5f6g7h8i9",
    "audience": "https://api.anthropic.com"
  },
  "target": { "type": "service_account", "service_account_id": "svac_..." },
  "workspace_id": "wrkspc_...",
  "oauth_scope": "workspace:developer",
  "token_lifetime_seconds": 600
}
```

`issuer_id` points to the federation issuer that you registered for Okta, an ID starting with `fdis_`. `target` maps matching tokens to a service account, identified by its `svac_` ID, and `workspace_id` names a workspace by its `wrkspc_` ID. The last two fields set the OAuth scope to `workspace:developer` and the token lifetime to 600 seconds in this example.